Three requirements point to one kind of server-side summarization on the Claude API: controlling the timing, continuing without a pause during summary writing, and retaining recent turns together with their thinking. Any of them calls for compaction on demand. A different wish, letting the API handle context within the ordinary requests already being sent, leads to compaction at a token threshold. Both options are in beta.